**EFS marking sample won't run on our pinned SDK**

*We pinned our Claude client SDK months ago and it's been stable. The sample for marking a customer as eligible doesn't work. Surely the pin isn't the issue?*

It may well be. The samples for the Enterprise Frontier Safeguards (EFS) eligibility list and for marking customers require the latest version of the client SDK, or of the `ant` CLI if you work from the command line.

For a platform that offers EFS to its customers, upgrading is the first troubleshooting step. Move to the latest release, rerun the sample, and only then investigate whatever remains, such as a 403 error on the marking request or a 404 error on the newest list version.